**If I accidentally include an old message in a thread continue request, will the Claude API catch it and warn me?**

Don't count on it. With message threads (beta), the API doesn't compare a continue request's messages with the ones it already holds. A message you send again can end up in the conversation twice, or the request can return an error. One known error case is a continue request that starts with the previous response, which the thread has already stored.

Track what is new on your side and send only that. The new messages usually begin with a `user` message, containing either the next user turn or the `tool_result` blocks that answer a `tool_use` in Claude's previous response.